**Where to find starting components for an MCP App design**

A designer who wants existing components and patterns to begin from, instead of drawing an MCP App's interface from a blank canvas, can open https://www.figma.com/community/file/1597641111449594397/mcp-apps-for-claude. That link leads to the Figma UI kit that Anthropic's MCP App design guidelines recommend. MCP Apps are interactive UIs displayed inside conversations with Claude.